**I mostly use Claude on my phone. Will break reminders and quiet hours work there, and where do I set them up?**

They do apply on your phone, but the setup happens elsewhere. You set break reminders (a nudge after a chosen amount of daily time with Claude) and quiet hours (light friction during windows you reserve for other things) in Claude on the web or in Claude Desktop. Once set, they apply across the web, Claude Desktop, and Claude Mobile. So open Claude in a browser or the desktop app, go to Settings > Wellbeing (Settings > Time and focus in the older Settings layout), and configure them there. Both controls are in beta on Free, Pro, Max, and Ultra plans.